Giving a Claude Managed Agents agent access to a third-party service like Asana or GitHub is done through an MCP server connection, which exposes the service's capabilities in a standardized way. One agent can have up to 20 such connections, with no two sharing a name. They are listed in the agent's optional `mcp_servers` array at `agents.create()`.